**The stream dropped mid-tool: does the Managed Agents loop start the tool again?**

A tool that is halfway through its work when the event stream fails keeps running in Anthropic's Python reference loop for Claude Managed Agents (beta; `anthropic` 2.19.0+, Python 3.11+), provided its step still applies, and so does an open approval prompt. On reconnecting, the loop forgets its `seen`, `calls`, `states` and `done` values, rebuilds them from the entire event history, and only then touches tasks. Death of the process is different: that tool runs again, so make tools safe to repeat. The duplicate guard is the uncleared `tasks` table:

```python
if step and (step, call_id) not in tasks:
    tasks[step, call_id] = group.create_task(step(call))
```